**How do I test whether Claude picks up my plugin's skill?**

*New to this. The plugin loads fine in Claude Code. What should I type to see the skill actually get used?*

Describe one of the situations that the skill's `description` line names. That line sits in the frontmatter of `SKILL.md`, and Claude uses it to decide when to load the skill. Take this expense skill:

```markdown
---
name: file-expense
description: File an expense report. Use when the user mentions a receipt, reimbursement, or expense, or asks to submit spending for approval.
---
```

In a Claude Code session with the plugin loaded, you could say that you have a lunch receipt you want reimbursed. Because this line drives the decision, write it as the situations a user would be in.